A computer science student runs Claude Code on an old laptop with little memory to spare. She wants to know whether recent versions use less of it, especially while the tool updates itself.

Two releases reduced memory use. In Claude Code 2.1.205, auto-update binary downloads began streaming to disk instead of being buffered in memory. That cut the updater's peak memory usage by roughly 400 MB, which is the larger saving on her machine.

Version 2.1.203 made a smaller reduction that applies at every launch. It loads a large bundled dependency lazily instead of inlining it, which reduced the binary size by about 7 MB and startup memory by about 7 MB. A version at or after 2.1.205 includes both changes.